**Q: Can I log what Claude does through the local Microsoft 365 connector? My OTLP collector is set up for Claude Desktop on 3P, but I see nothing about those calls.**

Yes. Claude Desktop records every approved tool call to the local Microsoft 365 connector as a `builtin_m365_call` event, and each record identifies the user. The events go to your OTLP collector with `service.name` set to `claude-desktop`.

The log level is the likely reason for the silence. The `otlpDesktopLogLevel` configuration key defaults to `error`, and you need `info` or `debug` to receive this event. After changing it, configure your collector to keep the log records whose body is `builtin_m365_call`.